**Keeping a published page up to date automatically**

For a page that should stay current without manual edits, publish it as an artifact first and then hand that artifact to a cloud scheduled task in Claude Code. Suppose a nightly run finishes and the page looks unchanged. Claude may be waiting on a permission prompt, or it may have been unable to make the change. Go to the scheduled task's detail page and open the run to respond to the prompt or find out what was left unchanged. The feature, once called routines, is in research preview.